**Q: Our designers keep debating how strict our system ought to be. Does the design-system skill in Anthropic's Design plugin take any position on that sort of thing?**

It does, in four principles. "Consistency over creativity" is the first, on the grounds that the system exists so teams don't reinvent the wheel. "Flexibility within constraints" follows, meaning that components should be composable rather than rigid. The third is "Document everything," which the skill explains with the line "If it's not documented, it doesn't exist." The last, "Version and migrate," holds that breaking changes need migration paths. The first two speak most directly to strictness. The design-system skill is in the Design plugin of Anthropic's knowledge-work-plugins GitHub repository.